**Q: I want Claude to write something really long in one go, and 128,000 tokens isn't enough. Is there any way past that cap?**

Yes, through extended output, a beta feature of Anthropic's Message Batches API (the API that processes Messages requests asynchronously in bulk). Send the `output-300k-2026-03-24` beta header with your batch, and the cap on each request's `max_tokens` rises from 128,000 to 300,000. You need a model that supports it, such as Claude Opus 5.5.

The name of the token-limit parameter depends on your SDK. Python code uses `max_tokens`, the Java and PHP SDKs spell it `maxTokens`, and the C# and Go SDKs spell it `MaxTokens`.